**Where do I assign roles to individual people?** *First week with self-hosted Claude Managed Agents and OIDC single sign-on. I'm looking for how the server knows who is an admin.*

The server works the role out from the groups inside the caller's OpenID Connect (OIDC) token. Each identity provider has an issuer entry in the settings file, and its `roles` list maps groups to `admin`, `developer`, or `user`:

```yaml
roles:
  - group: cma-admins
    role: admin
  - group: "eng-*"
    role: developer
```

A person in both `cma-admins` and `eng-web` matches two entries and becomes `admin`, because the highest matching role wins. A token whose groups match nothing is refused with `403`, and the server's log line contains `token holds no role`. Group names like these aren't safe with providers such as Google and GitHub Actions, which share one issuer URL among all customers.